Over the winter holidays, a school district's IT coordinator wants one of the district's agent deployments to stop for two weeks and then pick up again in January. He has no wish to retire it, only to put it on hold and later bring it back.

The beta Deployments API in the Claude API offers a matching pair of endpoints for this, both `POST` requests under the deployment's ID:

```
POST /v1/deployments/{deployment_id}/pause      # Pause Deployment
POST /v1/deployments/{deployment_id}/unpause    # Unpause Deployment
```

Before the break he calls the `/pause` endpoint with his deployment's ID in place of `{deployment_id}`. When classes resume, he calls `/unpause` on the same ID. These two calls are separate from archiving, which has its own endpoint ending in `/archive`.